Scope a first version, launch it, grade it, and plan the upgrades as v1 and v2 in a file named NEXT-DIRECTIONS.md: this loop organizes how one Claude Code skill helps founders build on Claude Managed Agents. A founder's idea does not have to be a recurring task to qualify, and the session is not framed around a clock as a workshop would be. That general-purpose, iterative design is what the CLAUDE.md of anthropics/launch-your-agent sets out for the launch-your-agent skill.